Claude Mythos 5 is the only model that has SDK-side refusal retries on the Claude API but is absent from the list for Amazon Bedrock (bedrock-runtime). On bedrock-runtime, support extends to Claude Mythos 5.2 and 5.1; Claude Fable 5.2, 5.1, and 5; Claude Opus 5.6, 5.5, and 5; Claude Sonnet 5.6 and 5.5; and Claude Haiku 5.5. These retries come from client-side fallback, beta middleware that works with the Messages API.